**Voila API plugin: it only handles automatic courier picking, right?**

No. Automatic courier selection is one of three shipping workflows that the Voila API plugin for Claude supports. That one is called Smart Shipping. The second is Manual Selection, and the third is Bulk Asynchronous processing. A developer who wants the courier chosen automatically would ask Claude about Smart Shipping, for instance with the listing's suggested prompt "Create a shipment using Smart Shipping to a UK address". The other two workflows are supported by the same plugin, which is listed in the Claude plugin marketplace as an integration guide for the Voila API.